**"Unarchive all" in the Claude Code VS Code extension**

"Unarchive all" was added as an action on the Archived sessions group in the Claude Code VS Code extension, in version 2.1.277 on September 18, 2026. It shipped together with a notice that appeared when inactive sessions were archived automatically. That notice was one-time, so it did not repeat.